**Q: Our Zoom integration runs in the browser. My understanding is that the SDK won't give me raw frames there, so I need an outside recording tool, and I still have to make Zoom tell people they're being recorded. Have I got that right?**

You have both parts right. The Raw Recording guide in the Zoom plugin, a partner-built plugin in Anthropic's knowledge-work-plugins repository, says Web has no native Zoom SDK support for raw recording, which is the capture of unprocessed audio and video frames. For browser-based recording it tells you to use a third-party browser recording solution. It marks the second step as important: call the recording API so that the "This meeting is being recorded" notification is triggered, for compliance.